Several tool calls in a Claude Managed Agents session can be awaiting approval together. The client handles this by treating every tool-use event marked `evaluated_permission === 'ask'` separately and giving each exactly one response. If an `agent.tool_use` and an `agent.mcp_tool_use` event both ask, they receive two replies. Each of those replies is a `user.tool_confirmation` event.